Trust in clinical AI has multiple layers, Epic's SVP of R&D Seth Hain told Anthropic, and the first is that clinicians and health systems believe the vendor truly understands their needs. Epic addresses this by sending its developers to work in person beside clinicians and staff, learning each workflow step and seeing where software and human interaction each belong. The company has long required this practice and calls it immersion.